# Design note: how each client gets AWS credentials for Claude on Amazon Bedrock

Our services and scripts call Claude on Amazon Bedrock's `bedrock-runtime` endpoint from several languages. The decision is to keep keys out of source code and rely on each tool's way of picking up AWS credentials from its surroundings.

**Python and TypeScript.** The `AnthropicBedrock` client in either SDK can take keys as constructor arguments. When we omit them, it uses the default AWS credential providers, for instance `~/.aws/credentials` or the environment variables `AWS_ACCESS_KEY_ID` and `AWS_SECRET_ACCESS_KEY`. A job that passes temporary credentials by hand adds `aws_session_token` (Python) or `awsSessionToken` (TypeScript).

**Go.** The `bedrock` package, `github.com/anthropics/anthropic-sdk-go/bedrock`, is imported alongside `github.com/anthropics/anthropic-sdk-go` and supplies an option that uses the default AWS credential provider chain:

```go
client := anthropic.NewClient(
	bedrock.WithLoadDefaultConfig(context.Background()),
)
```

Requests then go through `client.Messages.New` with `anthropic.MessageNewParams`.

**C#.** A helper provides the credentials, and the code fails at construction if none come back:

```csharp
using Anthropic.Bedrock;

AnthropicBedrockClient client = new(
    await AnthropicBedrockCredentialsHelper.FromEnv()
    ?? throw new InvalidOperationException("AWS credentials not configured.")
);
```

Calls use `await client.Messages.Create(...)` with a `MessageCreateParams` that sets `Model`, `MaxTokens` and `Messages`.

**The `ant` CLI.** When pointed at Bedrock, it signs using the default AWS credential chain, except when `AWS_BEARER_TOKEN_BEDROCK` is set. Scripts meant to use the chain leave that variable unset. They also leave `ANTHROPIC_API_KEY`, `ANTHROPIC_AUTH_TOKEN`, `ant` profiles (`--profile`, `ANTHROPIC_PROFILE`), Workload Identity Federation variables and other clouds' settings unset, since those override the Bedrock region and can route requests away from Bedrock.